An engineer supporting a Claude-based code review service is drawing a map of which identities can see which folders in a customer's bucket. He needs the exact reach of the one Anthropic uses for fetching stored data.

That identity is the read role of the Enterprise Frontier Safeguards (EFS) Amazon S3 setup on Claude Platform, with the policy `anthropic-read`. It covers six prefixes: `slab/`, `media/`, `slab-manifest/`, `safeguards-data/slab/`, `safeguards-data/media/` and `safeguards-data/slab-manifest/`.

- `ReadRetentionPrefixes` allows `s3:GetObject` and `s3:GetObjectVersion` on objects there.
- `ListRetentionPrefixes` allows `s3:ListBucket` and `s3:ListBucketVersions`, limited to those prefixes by an `s3:prefix` condition.
- `DecryptThroughS3` allows `kms:Decrypt` on the bucket's KMS key, only through S3 by way of `kms:ViaService`.

The policy grants no write and no delete. On his map, this role gets read and list marks on those six prefixes and nothing on `transcripts/` or the review folders.